**Automatic updates for Claude Desktop in Claude for Government**

Automatic updates for Claude Desktop are a decision to make during a Claude for Government fleet deployment. An agency that distributes app updates itself takes three steps: it blocks automatic updates on the Config page, locks that setting, and adds the profile key given in the Claude for Government documentation. Any agency that does not handle update distribution itself leaves automatic updates on.